The requirements and design play in Claude Academy's AI-native SDLC playbook begins after a product owner approves intent.md, the file recording what was asked for. Claude takes that file and produces a requirements and design spec, saved as spec.md. The organization's skills, meaning its brand, security, compliance and UX policies written as skills, guide the work. The product owner acts as reviewer of the spec and does not author it. The intended result is a document that the engineering team can plan against, with any areas of concern flagged.